**Q: Honestly, I never read API docs. Will an MCP SDK tell me at run time if I'm using something that's being retired?**

A Tier 1 SDK (per SEP-1730) should. SEP-2596 (Final, created 2026-04-17) says that once the Model Context Protocol revision deprecating a feature is released as Current, Tier 1 SDKs SHOULD emit a runtime warning when that feature is exercised. They use the language's idiomatic mechanism, for example `DeprecationWarning` in Python, `process.emitWarning` in Node.js, or a configurable logger.

The policy gives two reasons: the warning reaches developers who skip API documentation, and it is an observable signal that a conformance test can assert against. It is a SHOULD, unlike marking the API deprecated with the language's native mechanism, which is a MUST.